Copying and pasting documents for 10 hours a day left many lawyers unhappy with their work before AI, according to one executive speaking about his own lawyer friends. He said those friends now say they love their job, and he offered the opinion that "it's the best time ever to be a lawyer." The speaker was Spellbook CEO Scott Stevenson, whose company sells Claude-powered contract drafting and review tools, quoted in an Anthropic customer case study.